**Backfilling Claude API user profiles returns 429. Did we hit a maximum count?**

*Our script creates one profile per existing customer and started failing partway through.*

There is no maximum count: an organization can hold any number of user profiles, the per-customer records that let Anthropic distinguish your end customers' traffic. What you hit is the rate limit on creating them. Going over it makes the API answer with a `429` error that includes a `retry-after` header. For a bulk registration of an existing customer base, contact your Anthropic account team before you run it, because they can raise the limit for that job.